**Tool results in both the input and the output of a turn span**

*My parser for Claude Managed Agents turn spans assumes tool results are always input. It choked on one inside `gen_ai.output.messages`. Bad data?*

The data is fine, and the parser should accept tool results on either side. With the Full content mode, which adds prompts and responses to OpenTelemetry spans, a turn span (`anthropic.session.turn`, one per agent turn) splits its content like this:

- `gen_ai.input.messages`: your messages and tool results, `system.message` events, and messages from other threads.
- `gen_ai.output.messages`: the agent's messages, tool uses, and tool results.

Check `anthropic.content.truncated` as well. It's `true` when content was shortened to fit the span's limit, which is 0.75 MB by default.